Fine-tuning, meaning further training of a pretrained language model on additional data, is not currently offered through the Claude API. Customers who want to explore the option should ask their Anthropic contact. Claude itself is not a bare language model: it has already gone through fine-tuning to make it a helpful assistant.